**Q: Just confirming: the masked Schwab account number can't be passed to the Schwab tools, right? I need the key?**

That's right. Schwab returns each account as a masked number, such as `****1234`, together with an `accountKey`. Every Schwab tool that takes an account takes the key, and the masked number is not a valid input.

The Schwab read rules in Anthropic's Claude for Financial Advisors plugin put two limits on the key. It is good for the current conversation only, so it can't be carried over to a later one. Claude must also never return a key in a field. The key is an input for tool calls within one conversation.